**An update entry with nothing in it**

Mei built a small dashboard that posts a notice whenever an admin changes the company's plugin marketplace. Some notices arrive with no changes listed, and she suspects a parsing bug.

Her code may well be fine. In Anthropic's Compliance API activity feed (`GET /v1/compliance/activities`), the `marketplace_updated` activity logs an admin updating an organization marketplace, named by `marketplace_id`. Its optional `updates` array lists the setting changes that the update applied. When an update altered no recorded setting, as happens with a sync, that array comes back empty.

```
GET /v1/compliance/activities?activity_types[]=marketplace_updated
```

Mei adjusts the dashboard so it posts details only when `updates` has entries and labels an empty array as an update with no recorded setting change. Since the field is optional, her code also handles activities where `updates` is missing entirely.